**My assumption was that switching off thinking only removes the reasoning text and leaves the answer just as good. Is that wrong?**

Yes, it carries a quality cost. On Messages API models that allow it, such as Claude Haiku 5.5 with `"disabled"` or Claude Sonnet 5.5 with `"between_tools"`, turning off thinking means no reasoning happens first, which lowers quality on tasks with several steps. Two tool problems can show up: Claude leaves out a tool call that the task needs, or it writes the call as plain text. The Turn off thinking troubleshooting page covers fixes for both, along with errors about `"disabled"` and `"between_tools"`. If you only want reasoning text hidden from users, set `display` to `"omitted"` in the thinking configuration instead.